`/v1/messages` is the endpoint named in the data handling terms of Claude's web fetch tool, and it counts when the request carries the `web_fetch` tool. Those terms mark the tool as eligible for zero data retention, with restrictions for Covered Models, and as not eligible for HIPAA. A request includes the tool through an entry in `tools`, such as this one for the basic version:

```json
{"type": "web_fetch_20250910", "name": "web_fetch"}
```